Turning off **Report desktop usage to this organization**, the usage analytics switch in the Enterprise Admin Console, has three effects on data collection. Users' Claude Desktop apps stop reporting at their next configuration check, which happens every 10 minutes by default. Those apps also discard any counts that they haven't sent yet. Finally, Anthropic stops recording Claude Code settings downloads, the records that show when Claude Code in a terminal, an IDE, or a script downloaded the organization's settings. Data that Anthropic already stored isn't deleted by this change.